An `action_taken` review notice in Anthropic's beta Compliance API reports an action, and three documented types can represent it: `BetaComplianceReviewWarningLetterAction`, `BetaComplianceReviewOrganizationBannedAction` and `BetaComplianceReviewOtherAction`. An unfamiliar action type may also turn up, because new ones can appear, and the API reference instructs callers to accept types they don't recognize. These alternatives are grouped under the type `BetaComplianceReviewNoticeAction`.